A CRM administrator, Leila, notices that one prospect shows up twice in her team's send activity and wonders whether something fired twice by mistake. The manager-report skill in the Common Room plugin notes an ordinary cause: a workflow often sends one contact to several destinations, such as an Outreach sequence plus a Salesforce export.

The destination's name shows which kind it is. Names of the form `addTo…Sequence` are sequences. Names of the form `exportTo…` and `create…Prospect` create CRM records.

Claude fetches the destination names in use once, by querying `actions` by `["sepDestination"]` with this filter:

```
repMetrics: ["recordsAddedToSep"]
```

With that list, Leila can tell whether the prospect's two entries are one sequence send and one CRM record, and Claude can pass just the sequence names as `sepDestinations` in later queries.